For simplicity, a nonprofit's donor-research bot treats every Claude refusal alike: discard whatever came back and ask another model from the top. The bot relies heavily on server tools, and a reviewer asks what that shortcut could cost.

It can cost the tool work twice. Any retry that doesn't continue the partial response can run the refused request's server tools again and bill them again.

Fallback credit, in beta on the Messages API with the `fallback-credit-2026-07-01` header, offers the alternative. When the refusal's `fallback_has_prefill_claim` is `true`, the bot adds the refused `content` as one assistant message at the end, minus tool calls without results and trailing whitespace, and sends `fallback_credit_token`. Server tools that already ran are then not repeated. Some refusals have no token at all, and a retry sent without one carries the same risk of repeated tool runs and charges.